**Q: I already validate everything with Zod in my Node app. Can I reuse a Zod schema for a Claude tool instead of hand-writing JSON Schema?**

Yes. The Anthropic TypeScript SDK has a beta helper, `betaZodTool`, that builds a runnable tool from a Zod schema. A runnable tool is a tool definition bundled with the `run` function that executes it. Import the helper from `@anthropic-ai/sdk/helpers/beta/zod` and pass a `name`, an `inputSchema`, a `description` and `run`. In this example, `z` is Zod:

```ts
import { betaZodTool } from '@anthropic-ai/sdk/helpers/beta/zod';

const weatherTool = betaZodTool({
  name: 'get_weather',
  inputSchema: z.object({
    location: z.string().describe('The city and state, e.g. San Francisco, CA'),
    unit: z.enum(['celsius', 'fahrenheit']).default('fahrenheit'),
  }),
  description: 'Get the current weather in a given location',
  run: async (input) => {
    return `The weather in ${input.location} is ${input.unit === 'celsius' ? '22°C' : '72°F'}`;
  },
});
```

Put `weatherTool` in the `tools` array of `anthropic.beta.messages.toolRunner()` to use it.